A grant-writing workspace lets nonprofit staff rename a draft, tag it with a funder and adjust its spending cap. The developer has been storing all three in a separate database, believing that a live agent conversation accepts changes only to its tools and connected servers.

That belief stretches a narrower rule in Claude Managed Agents. After a session is created, only `tools` and `mcp_servers` can change among the agent-configuration fields, the group that also includes `model`, `system` and `skills`. A session's `title`, `metadata` and `budget` are outside that group and have their own session-update paths.

The draft's name fits `title`, the funder tag fits `metadata`, and the cap is the session `budget`, whose amount is in cents ("500" is $5). `vault_ids` is different again: it is create-only, and the API rejects an update to it with "Not yet supported".